The quickest row in a table of Claude API test setups can still be ruled out. Its eval quality may fall short of the bar, it may break a limit placed on the second wait, or its cost per task may exceed what the user agreed to pay. Any one of these failures removes that model, effort and thinking configuration, judged with its switched-on changes, from both result slots. A measured latency search calls the setups that survive all three tests eligible, and speed is ranked among them only.